Some callers already know that their goal is to explore data in Informatica's IDMC and have no wish to run a whole plan. They can invoke discovery directly through a server placed one layer beneath the planner MCP. In the Claude marketplace on claude.com, that Model Context Protocol server is named Informatica Data Exploration.